**Questions and answers: Pratham's use of Claude in Indian classrooms**

*Who is Pratham?*
It is one of the world's largest education nonprofits. According to the Claude customer case study about it, Pratham began in India 30 years ago and works in nearly every Indian state. Millions of children take part annually in programs covering early literacy through vocational training, and more than 30 countries have adopted those programs.

*What did it build with Claude?*
The Anytime Testing Machine, or ATM, a practice assessment system designed for the conditions in which Pratham actually works.

*Do students type their answers?*
No. They write on paper by hand and photograph the page. The ATM converts the photographs into text, after which Claude evaluates each response for its content, accuracy and expression.

*Which languages does the feedback use?*
Pratham AI Lead Sravana Chandra said Claude readily produced feedback that combined Hindi and English. Most of the text stayed in Hindi, with English kept for cases where it was relevant, scientific terms being the example given. The case study names no model version for this result.

*How widely has the Claude-powered version been used?*
At the time of the case study it had finished more than 1,500 student assessments in 20 schools. Pratham planned to expand it to hundreds of thousands of students across India.

*Is the Second Chance program part of that count?*
The case study treats it separately. Second Chance was serving 15,000 women preparing for the grade 10 exam, and it planned to move fully onto the Claude-powered pipeline by the end of 2026.